A CFO at a Web3 business needs current balances, gain and loss figures and a few reports before a board meeting. She asks her analyst which actions Claude has available for that in their crypto books. The analyst checks the Breezing connector, which gives Claude the Public API of Breezing, their crypto accounting software.

Its calculation and reporting tools include these six:

```
balances_calculate
balances_get
ngl_calculate
reports_create_account
reports_create_explorer_balances
reports_create_token
```

The Breezing listing in the Claude marketplace describes the related abilities in words: Claude can list balances, start balance and net gain or loss calculations, and generate token and account reports. Breezing itself prices transactions in the user's base currency and computes cost basis and net gain or loss.